**Delivering MCP events to Claude Code**

A server author who wants upstream events to reach Claude Code should plan on poll or push delivery and not on webhooks. The community-maintained Extension Support Matrix lists "Poll, push" for Claude Code, a host application, in its column for the Model Context Protocol (MCP) Events extension, and a listing of modes there means only those modes work. The matrix also cautions that most of its Events entries follow the draft specification from before SEP-3415 became Final.